**Decision guide: getting a second opinion in Claude Code after January 5, 2027**

The experimental advisor in Claude Code, a feature that adds a second model's input to a task, turns off starting January 5, 2027 for people who use Claude Code through Anthropic's own API and apps, except Claude Enterprise in AWS Marketplace. Anthropic's changelog entry of December 21, 2026 leaves affected users with three courses of action.

**1. Work without a second model.** This choice follows Anthropic's own reasoning for the shutoff. The company said that models have grown much more capable in the time since the advisor was introduced, and that most tasks therefore no longer need input from a second model.

**2. Ask Claude for a subagent.** A user who still wants a stronger model to give a second opinion can ask Claude to use a subagent with that model. Anthropic offered this as the route for people who continue to want that opinion once the advisor is off.

**3. Turn the advisor back on.** An environment variable re-enables the feature. Two points bear on this choice. First, Anthropic qualified the option with the words "for now". Second, advisor calls made while the feature is on count toward the plan's usage limits or are billed, and the treatment depends on both the plan and the advisor model. Those are the two things to check before re-enabling it.